Safeguard integrates with the Claude Compliance API to monitor Claude usage as part of AI-native software supply chain security. It surfaces vulnerabilities and risks and pairs them with AI-driven remediation across the lifecycle. The Compliance API that Safeguard builds on lets security platforms monitor Claude activity and is available to Claude Enterprise plans and Claude Platform customers.